An elevator maintenance firm turned on Claude's Compliance API last week. Its developer scheduled a job that rereads old date ranges each night, hoping that last spring's security sign-offs will eventually show up.

They will not. The Activity Feed records changes to attestations, the values saved for controls on the Security posture page, but it never adds activities later for changes made while the Compliance API was off. The same holds for changes from before the feed began recording these activities for the organization. Rarely, a change of any kind goes unrecorded as well.

The nightly reread can be removed. For current results, the developer should use the Security posture results endpoint. Code that joins the two needs a branch for a failed match, because that endpoint can omit a control that an activity's `control` field names.